Zoom Calendar's `calendars` group has four endpoints in the granular scopes reference of the Zoom plugin, which is part of Anthropic's knowledge-work-plugins repository. Each is paired with an unsuffixed OAuth scope and its `:admin` variant:

```
Get the specified calendar          calendar:read:calendar
Create a new secondary calendar     calendar:write:calendar
Update the specified calendar       calendar:update:calendar
Delete a calendar owned by a user   calendar:delete:calendar
```

No `:master` scope is listed for any of the four.